Arjun is writing a test runner for Windows that sandboxes each step. Only one step needs a local database, so he would like to allow local connections for that step alone, or switch them on midway through the session.

Anthropic Sandbox Runtime (srt) on Windows (alpha) allows neither. The loopback mode named by `network.allowLocalBinding` belongs to the machine's install, so it cannot change for a single command and it cannot change through `updateConfig()`. Both attempts are refused in the same way as a session that asks for the wrong mode, with the code `wfp_loopback_mismatch`.

Changing the mode means running `windows-install` again, elevated, with `--force`. After that, Arjun's runner can call `reset()` and then `initialize()`, which re-checks the requested mode against the installed one.